Tomás, a sysadmin for a publishing house, was about to save a credential by typing `echo` followed by the pasted value, which would leave it in his shell history. The credential is the environment secret of a Claude Code self-hosted environment (public beta on Team and Enterprise plans), and the runner, the process that executes sessions on his host, reads it from a file. These two commands store it:

```bash
mkdir -p /etc/claude
(umask 077 && cat > /etc/claude/environment-secret)
```

Using `/etc/claude` needs root. After running the second command, Tomás pastes the secret, presses Enter, and then presses Ctrl-D. Because `cat` reads from the terminal, the secret stays out of shell history. The `umask` inside the subshell makes the file readable only by its owner, the user who ran the commands, so a runner started as a different user can't read it.